A traveler may know only the country or city of a trip, or may want to stay near a particular venue, landmark or other point of interest. Any of these can serve as the location in a search for hotels and other accommodations, together with the travel dates. The trivago MCP server, listed as Trivago in the Claude marketplace, supports searches of this kind.